**Three unrelated prototypes came back from Claude Opus 4.8 with nearly the same colors and fonts. Did something in my prompt cause that?**

What you are likely seeing is the model's own house style. Claude Opus 4.8 has strong design instincts and a consistent default look, so you can check your prototypes against these traits:

- **Background:** warm cream or off-white, roughly `#F4F1EA`
- **Accent color:** terracotta or amber
- **Display type:** a serif such as Georgia, Fraunces or Playfair
- **Emphasis:** individual words set in italics as accents

If your pages match that list, they reflect the default palette and typography of Claude Opus 4.8. The default is persistent, and the reliable ways to replace it are a concrete alternative spec or a request that the model propose options before building.